Each turn of a manually managed message thread (beta, the Claude Messages API's best-effort server copy of a conversation) raises four questions. What would be resent if the server copy is gone? Which response does the next request continue from? Was the last reply produced by resending everything into a new thread? Can this conversation use a thread at all? The Python pattern answers them with four pieces of state, in that order: a list named `history`, a response id named `previous_id` that starts as `None`, a flag named `replayed` that starts `False`, and a flag named `threaded` that starts `True`.